**Q: I've built Streamable HTTP servers for MCP before, and I always expose a GET route for server-to-client messages. Do I keep it when moving to the stateless design?**

Drop it for that protocol version. SEP-2575 ("Make MCP Stateless", a Final Model Context Protocol proposal created 2025-06-18) removes the HTTP GET endpoint that Streamable HTTP used for server-to-client messages, and all communication uses POST. A client that wants ongoing notifications sends a `subscriptions/listen` request by POST, and the server responds with an open SSE stream (`Content-Type: text/event-stream`). The SEP shows the design at the time it was accepted, so compare your implementation with the current MCP specification and its changelog.